A travel booking assistant running on `claude-opus-5-6` chose its functions well when it had 20 of them. After the team added hotels, trains, car rental and loyalty programs, the count reached 120, and the assistant began calling the wrong function more often.

The symptom matches a known limit: Claude's ability to pick the right tool degrades once more than 30–50 tools are available. The tool search tool on Claude Platform is built for this. It has Claude search the catalog and load only a focused set of relevant tools on demand, so selection accuracy stays high even across thousands of tools.

The developer adds `tool_search_tool_bm25_20251119` to the Claude API `tools` array and marks most booking tools with `defer_loading: true`. A question about trains can then bring just a few relevant tools into context. Tool search is available on Claude 4.5 and later models, including `claude-opus-5-6`.